A manufacturer sends outbound traffic from its plant network through a forward proxy. When the team first linked Claude to its parts database, it added the proxy's CA (certificate authority) to the container images and has run those custom builds ever since. Now an upgrade is due, and the custom builds belong to the old release.

The upgrade procedure for MCP tunnels in Claude Enterprise has a step for this case. After the new release passes cosign verification, and before the release is prepared, the team rebuilds those images on the new release and pins the new digests. The rebuilt digests then count as acceptable later: Helm's rendered output may contain digests verified or built for this release, and Docker Compose users keep the rebuilt images that they just pinned in `.env`.